**An HTTPS service on port 8443 and Claude Tag**

A service that answers HTTPS on port 8443 doesn't become reachable for Claude by listing that port in a Bundle's domain entry when the environment is hosted by Anthropic. The same holds for any HTTPS port besides 443, for private network addresses, and for protocols other than HTTP, SSH being one. These are limits of the allow entry, the request-permitting kind of domain entry in the Claude Tag API (beta, Claude Enterprise organizations only).